**If your setup has this, do that: conditional steps for `gateway` mode**

Some work for the egress gateway of self-hosted Claude Managed Agents applies only to certain Kubernetes setups. The gateway, `cma-egress`, ships in the release archive and is a proxy between sandboxes and the internet. Find the rows that describe your environment and handle them before the install.

| Your setup | Action |
|---|---|
| Azure Kubernetes Service (AKS) | Meet the AKS requirements for `gateway` mode. |
| Node-level DNS | Turn it off on sandbox nodes. A sandbox that can reach it fails its startup checks. |
| Your own network policies allow cluster DNS | Exclude sandboxes from those policies. |
| A sandbox image that you built | Start the worker through `cma-with-egress`. |
| Prometheus scrapes port 9464 | Set `server.telemetry.prometheus.scraper.namespace` in `cma-server-values.yaml` to the namespace where Prometheus runs. |
| A policy of yours limits port 8400 | Add `egressGateway.ownAPIPortPolicy: true` to `cma-server-values.yaml` to keep the limit. |

The last two rows share a cause. The server chart's upgrade adds a network policy over the servers' pods, which shuts the metrics port, 9464, and lets any source reach the API port, 8400. One admitting policy is enough for a connection to pass, so a stricter policy of yours can't narrow that access without the setting.

When both of those rows apply, don't follow the Prometheus row as written. With `ownAPIPortPolicy: true`, leave `scraper.namespace` unset and allow the scraper on port 9464 in your own policies.

Those policies also take on port 8400. They must let in your clients or load balancer, the dispatcher and sandboxes from the `cma` namespace, and the `cma-server` namespace's pods labeled `anthropic.com/role: environment`.